https://console.cloud.google.com/agent-platform/claude-platform is the address of the Claude page in the Google Cloud console. Subscribers to Claude Models on Google Cloud (Anthropic managed), the Claude API that Anthropic runs and you reach through your Google Cloud project, use it to return after the Marketplace purchase. Once the page loads, make two selections in order: first your project, then **Anthropic managed**.